A sales enablement lead at a startup has plenty of call recordings and reusable email drafts, yet not one document that says "Our voice is..." He fears that material which only shows the voice, and never states it, will be scored as nearly worthless.

Tribe AI's Brand Voice plugin for Claude Cowork handles this through its discover-brand skill. Explicitness, a ranking factor worth 25%, normally favors documents that define the voice outright. When no AUTHORITATIVE sources (official brand documentation) exist, the skill raises two explicitness scores, because conversational patterns then carry more prescriptive weight. "Inferred from conversational patterns" goes from 0.2 to 0.5. "Implicit patterns in templates or examples" goes from 0.4 to 0.6. The other explicitness scores, 1.0 for explicit brand instructions and 0.7 for documented tone guidelines, are unchanged. His recordings and drafts would both gain on this factor.